**I'd like maximum coverage, so why not put every supported model in `fallbacks`?**

That list would be rejected with a 400 `invalid_request_error`. Server-side fallback (beta, header `server-side-fallback-2026-07-01`) accepts a list only when it meets all of these rules:

- It has three entries or fewer.
- Each entry names a permitted fallback model for the requested model.
- You can access each named model.
- No entry names the requested model itself.
- No two entries resolve to the same model.

Permission depends on the model you request. Retrieve that model with the beta and read its `allowed_fallback_models`:

```text
GET /v1/models/{model}
```

Choose up to three different models from that field.